**Naming the store that holds a memory**

Because every memory (a text document at a path) sits inside a memory store, reading one from Terraform starts with identifying that store. Store IDs look like `memstore_...`, and the value is passed as a String. In the Anthropic Terraform provider, `betas`, `view`, `find_one_by` and `memory_id` can all be left out, while this store ID cannot: it is `memory_store_id`, the only required argument of the `anthropic_beta_memory` data source.

```hcl
memory_store_id = "memstore_..."
```